**I'm drafting a rollout ticket for adding session transcripts to our existing Claude Compliance API job. I've listed "request new key, enable setting, upgrade clients." Anything missing?**

If your job already pulls chats, files, and projects, you can strike all three items. The session endpoints use the same Compliance Access Key and the same `read:compliance_user_data` scope as the chat, file, and project endpoints, so no new key, scope, setting, or client update is needed. Listing sessions organization-wide has no prerequisite.

One optional task remains. If you want to filter the remote session list (sessions in the cloud) to particular users, you need their user IDs from List organization users. The local session list, for sessions on users' machines, has no user filter. These endpoints serve Claude Enterprise organizations only.